**Q: How does Claude for Teachers get at my state's standards?**

Through Learning Commons, a curriculum connector that educators can connect to in Claude for Teachers, Anthropic's free offering for US K-12 educators and districts. According to Anthropic, connecting to Learning Commons gives Claude access to academic standards across all 50 states and grounds lesson plans in evidence-based curricula. The free plan for verified US K-12 teachers lists connectors to evidence-based curriculum among its features and names Learning Commons as one of them. Anthropic describes the purpose of these curriculum connections as letting you build lesson plans grounded in your own state's standards.